**Q: I keep seeing Mem0 come up for coding agents. We run a support team and also do some long research projects, so I'm curious whether it's pitched at anything beyond programming?**

It is. Mem0's listing on the Claude marketplace names three example uses, and only the first involves code. The listing describes Mem0, which gives Claude persistent memory across sessions, as useful for coding assistants that remember your codebase conventions, for support agents that recall customer history, and for research workflows that build context over weeks. It then widens the claim to "any use case where Claude resets back to zero today." Both of your cases, support and long-running research, are therefore among the examples that the listing itself gives.